**An owner can view the limit but not edit it**

An organization owner in Claude for Government who opens the organization's Billing page can see the dollar limits on what that organization may spend from its billing account over 5 hours or 7 days. The owner has no way to raise, lower or clear those limits. Changing them is the job of a tenant administrator, the role that sets spend caps.